**Calling vault endpoints over raw HTTP or through the SDK**

A hand-written HTTP request to `/v1/vaults`, or to the credential paths nested beneath it, needs three things in Claude Managed Agents: an API key, an `anthropic-version` header, and a beta header. Code that goes through `client.beta.vaults.*` in the Python or TypeScript SDK can skip the third, because the SDK sets it. Memory store endpoints use a different value, `agent-memory-2026-07-22`, and sending both on a memory store request returns a 400. The one for vaults and credentials is `anthropic-beta: managed-agents-2026-04-01`.